A customized `/pipeline-review` skill in Claude Cowork, adapted from the version in the Sales plugin, carries the user's stage criteria, at-risk thresholds and review doc format. It can be shared with teammates. Once it is shared, every rep scores their own pipeline the same way, and the team meeting reads from one consistent doc per rep.